A freelance developer has inherited two client apps with Zoom built into them. One needs a routine version bump, while the other belongs to a customer who is many releases behind. She wants written instructions for both jobs.

The partner-built Zoom plugin in Anthropic's knowledge-work-plugins GitHub repository, a Claude plugin for planning, building and debugging Zoom integrations, includes a reference file for this. The SDK Upgrade Guide, at `skills/general/references/sdk-upgrade-guide.md`, covers version policy and upgrade procedures for the Zoom Meeting SDK and the Zoom Video SDK, which suits the routine bump.

For the customer far behind, the guide points to a different file, `sdk-upgrade-workflow.md`. It describes that file as a changelog + RSS, version-by-version migration workflow meant for customer upgrades from older versions to the latest.